"Beta Service" is the status that Anthropic assigns to Claude Platform OAuth. The term covers prerelease software, supplied under two sets of terms: your agreement with Anthropic (the Commercial Terms of Service are one example) and the Service Specific Terms. While the beta lasts, the OAuth endpoints, the parameters they accept, and the way they behave can all change. Anthropic also warns that Claude Platform OAuth might not be suitable for production use.